**Two stream messages that look alike but mean different things**

Hiro maintains an SDK and routes two notifications to one handler because their contents match. Users report that the app keeps showing a feed as live long after the server ended it.

In the Model Context Protocol (MCP) Events extension (SEP-3415, created 2026-10-05, status Final), push mode delivers notifications on a long-lived `events/stream` request. `notifications/events/terminated` has this shape:

```
{error: {code: integer, message: string, data?: object}, _meta: {"io.modelcontextprotocol/subscriptionId": string | integer}}
```

The shape is identical to `notifications/events/error`, but the meaning differs. The error notification says that a single event failed, while the terminated notification says that the subscription has ended. Hiro has to branch on the method name. On termination the client SDK SHOULD remove the subscription and notify the application.

```json
{"jsonrpc":"2.0","method":"notifications/events/terminated","params":{"error":{"code":-32024,"message":"Forbidden","data":{"reason":"Access revoked"}},"_meta":{"io.modelcontextprotocol/subscriptionId":1}}}
```